Google Cloud handles the account side of Claude Models on Google Cloud (Google managed). It manages rate limits and quotas, and its "Quotas for Anthropic Claude models" page explains how to request an increase. Invoices for the offering come from Google Cloud, which also governs data handling. For prices, consult Google Cloud's Generative AI pricing page, and note that the endpoint type (global, multi-region, or regional) also affects what you pay.